An investor reviewing a portfolio company's quarterly numbers sees sign-ups leveling off and notices that deals advance only when the CEO joins the call. She wants to know whether this is a recognizable pattern. Anthropic's Founder's Playbook, a guide to building an AI-native startup, says organic growth has a ceiling. Growth in the Idea, MVP and Launch stages often comes from founder-led selling, ranging from a well-timed Product Hunt post to personal relationships with early customers. That works only to a certain point, and most startups hit the limit in the Scale phase. The guide lists these signs: flattening user curves, rising customer acquisition costs, and a pipeline that only moves when the founder is personally involved. It says Scale-stage growth requires building a dedicated growth engine to reach new and broader audiences.